**Upgrade note: the session agent field in the Anthropic Go SDK**

A team moving a Claude Managed Agents service off Go SDK 2.16.0 should search its code for one identifier. An *agent* is the stored configuration that a *session*, a run of that agent, starts from. The session names its agent through the type `anthropic.BetaSessionNewParamsAgentUnion`, and one field of that type is spelled differently depending on the SDK version:

| Go SDK version | Field for selecting a specific agent version |
|---|---|
| 2.16.0 and earlier | `OfBetaManagedAgentsAgents` |
| later than 2.16.0 | `OfBetaManagedAgentsAgent` |

The spelling matters to code that needs a particular version of the agent, since that is the purpose of the typed variant. Code that supplies nothing but the agent's ID uses the other option, `OfString`:

```go
Agent: anthropic.BetaSessionNewParamsAgentUnion{OfString: anthropic.String(agent.ID)},
```

Here `agent` is the value returned by `client.Beta.Agents.New()`. That call always comes first, because no session can be started for an agent that does not exist yet.

While editing, confirm that the module and import paths carry the `/v2` segment. The SDK is installed with:

```bash
go get github.com/anthropics/anthropic-sdk-go/v2
```

and the two packages are imported as:

```go
import (
    "github.com/anthropics/anthropic-sdk-go/v2"
    "github.com/anthropics/anthropic-sdk-go/v2/option"
)
```

The `option` package supplies client options such as `WithAPIKey`.

If the upgrade raises a question about some other method, namespace, type or field, look the name up in the Go SDK repository or on the relevant documentation page. A cURL request body or another language's SDK is not a dependable way to work out what the Go binding is called.